If the Claude Messages API returns `each tool_use must have a single result` and the older of the two results is the async call's first running result (`status: "running"`), look at the newer one. A final newer result replaces both, so only that block remains. A newer result that is also running gets removed for now, and its output is sent after Claude's next response. The 400 error arises because no response from Claude lies between the two results in `messages`.